Marcus leads a three-person design team at a small software company. In one week his people review each other's mockups, maintain shared components, write button labels and error messages, check screens for accessibility, digest interview findings and prepare specs for engineers. He wants one starting point in Claude for all of it instead of a separate home-made prompt for each chore.

The Design plugin for Claude Cowork covers that range. It accelerates design workflows from exploration to pixel-perfect specs, and its areas are critique, design system management, UX writing, accessibility audits, research synthesis and dev handoff. Marcus adds the plugin and gets its skills, such as /design-handoff and /research-synthesis, as a starting point that his team can customize. If an admin manages plugins at his company, the Design plugin may not be available to him yet.